A paralegal receives an agreement from a company that is both a customer and a supplier of his employer. He worries that an automated review might judge it by the positions the team takes when selling, even though this deal could be a purchase.

Anthropic's commercial-legal plugin, in the claude-for-legal repository, addresses this in its practice profile, which every skill reads first. Skills that review or assess a contract against the playbook are told to begin by determining which side the company is on. That is usually obvious from whose paper it is: if the counterparty is buying the company's product, the deal is sales-side, and if the company is buying theirs, it is purchasing-side. When the side isn't obvious, the skill is instructed to ask. It then reads the matching playbook section. The rule is explicit: "Never apply a sales-side position to a purchasing-side contract or vice versa."